Reusing an existing credential will not work if it predates the feature: on Claude Platform, a key issued before the beta Safety Cases API became available to the organization stays without access permanently. A test organization's keys get no access either. To list and answer the Safety Cases that Anthropic sends, an organization needs a Console Admin API key that was created while the Safety Cases API was available to it.